**Worked example: tracing `messages` through a manual streaming tool loop**

This trace follows the conversation history of a Python application that calls the Claude API with `claude-opus-5-6` and a `write_file` tool. It does not use the tool runner and needs per-token output, so a `while True` loop opens `client.messages.stream(model="claude-opus-5-6", max_tokens=64000, tools=tools, messages=messages)` on each pass, iterates the events, and reads `stream.get_final_message()` inside the `with` block. The responses below are hypothetical.

**Pass 1.** Suppose `stop_reason` is `tool_use`, with two calls whose paths are `notes.txt` and `../outside.txt`. Both are strings and fit the schema, but paths from the model are untrusted and the schema says nothing about location:

```python
ROOT = Path.cwd().resolve()
target = (ROOT / args["path"]).resolve()
allowed = target.is_relative_to(ROOT)
```

An ordinary `notes.txt` stays inside the root, so the tool receives `str(target)`. The second path fails, as would an absolute path or symlink leading outside. It gets a `tool_result` with `is_error: True` and the content "path escapes the project root". The history grows by two entries:

```python
messages.append({"role": "assistant", "content": response.content})
messages.append({"role": "user", "content": tool_results})
```

`tool_results` contains two items, a success and an error, each linked to its call by `tool_use_id`.

**Pass 2.** Suppose the request also includes a server-side tool and `stop_reason` is `pause_turn`, meaning that tool used up its iteration limit. Only the assistant entry is appended. The request goes out again without a tool result.

**Pass 3.** `stop_reason` is `end_turn`, and the loop breaks. It would also break if `[b for b in response.content if b.type == "tool_use"]` came back empty, or on `refusal`, whose tool calls may be incomplete and are never run.